**Q: I got Claude Platform on AWS working in Claude Desktop on my own laptop. Do I really have to repeat the setup by hand on everyone's machine?**

No. Claude Desktop on 3P accepts the Claude Platform on AWS provider from four places: the app itself, MDM (mobile device management), a bootstrap server, or the Enterprise Admin Console. Since your laptop already works, open the in-app configuration window again (**Developer > Configure Third-Party Inference…**), click **Export**, and deploy the exported file with MDM. Check your credential first. If **Credential kind** is **Static API key**, the file contains the key in plain text and deploying it places the key on every device, so use AWS sign-in or a helper script that prints a short-term key.